# Worked example: an industry trends run in the Multi-Agent Research System

An engineer wants a report on trends in artificial intelligence and tries the Multi-Agent Research System, the Python `research-agent` demo from `anthropics/claude-agent-sdk-demos`.

She runs `uv sync` to install dependencies, sets her key with `export ANTHROPIC_API_KEY="your-api-key"` (using her real key) and starts the program with `uv run python research_agent/agent.py`.

Five slash commands are available. `/research <topic>` does focused research on any topic, `/competitive-analysis <company>` analyzes companies or products, `/fact-check <claim>` verifies claims and statements, and `/summarize` summarizes all current findings. Her question concerns an industry, so she picks the remaining one, `/market-trends <industry>`:

```
/market-trends artificial intelligence
```

The work then follows the demo's pipeline:

1. The Lead Agent, the coordinator, breaks the request into 2-4 subtopics.
2. It spawns Researcher subagents in parallel. Each uses `WebSearch` to gather information from the web and has `Write` for saving its findings, which appear as Markdown files in `files/research_notes/`.
3. It spawns a Data Analyst to extract metrics and generate charts.
4. It spawns a Report Writer to create the final PDF report.

Afterward, the engineer opens `files/research_notes/` to read what each Researcher found. To review the run itself, she goes to the session folder, named in the pattern `logs/session_YYYYMMDD_HHMMSS/`. There `transcript.txt` gives her the conversation in human-readable form, and `tool_calls.jsonl` gives her the structured tool usage log.